# Worked example: from a surname to a thank-you draft with Claude's Blackbaud connector

A development officer has Claude connected to Raiser's Edge NXT through the Blackbaud connector. She needs to thank a donor and get ready to meet her, but her note gives only the surname Johnson.

**Step 1: search on the partial name.** The connector searches constituents, the donor records in Raiser's Edge NXT, by full or partial name across the database. She types:

> Find all constituents named Johnson in our database.

A search like this locates donors from part of a name and also helps find family members. She recognizes Sarah Johnson and uses the full name from here on, because full donor names give more accurate lookups.

**Step 2: combine the lookup and the draft.** Requests to the connector can be phrased naturally, as if asking a colleague, and several can go into one message when that helps. She writes:

> Show me the profile for Sarah Johnson, including her contact information and recent donations. Then draft a personalized thank-you email for her recent $500 donation to the Building Fund campaign.

A constituent profile is a detailed record with contact information, affiliations and giving history, so it lets her verify contact details, review the relationship and prepare for the meeting. For the email, Claude retrieves the donor's information and the gift details and writes a note that references the specific gift. The same approach suits acknowledging major gifts and other donor outreach.

**Step 3: review before sending.** She reads the draft through first. AI-generated communications should be reviewed before they go out, especially when they involve sensitive donor data.